Connected over SSH to a lab server, a graduate student tries to sign in to Claude Code. The browser step completes on her laptop, yet the sign-in never reaches the remote terminal.

The cause is the OAuth browser callback, the step where the browser hands the sign-in result back to localhost. In setups such as WSL2, SSH sessions and containers, that callback may be unable to reach localhost. Since Claude Code 2.1.126, the login command accepts the OAuth code pasted into the terminal when this happens:

```bash
claude auth login
```

The student runs the command on the server, goes through the browser step, and pastes the OAuth code into the terminal session. The same approach applies to a developer working in WSL2 or inside a container.